# How to subscribe to Claude Pro in the Claude for Android app

Claude for Android lets you sign up for the Claude Pro plan from inside the app, and the subscription is paid for as an in-app purchase. These steps follow the route that starts at the card titled "Want more Claude?" in Settings.

1. Launch Claude for Android and open its side menu.
2. Look at the bottom of the side menu and tap the gear, which leads to Settings. Your initials or your photo may appear there in place of the gear.
3. Find the "Want more Claude?" card in Settings and tap "Upgrade" on it.
4. Tap "Pro" to select the Claude Pro plan.
5. Pick a billing period. The two options are monthly billing and annual billing.
6. Tap "Get Pro plan."
7. Follow the payment instructions until the in-app purchase is complete.

The order of the taps matters when you are looking for the billing choice. On this route, monthly or annual billing is selected after "Upgrade" and "Pro," and before "Get Pro plan." The payment instructions come last, and finishing them completes the purchase.

Steps 3 to 6 apply when Settings displays the "Want more Claude?" card. If a card titled "Claude Pro" is there instead, tap its button that starts with "Get Pro plan" and continue at step 7.